**A pairing session: checking Claude Opus 4.8's limits from the terminal**

Two developers were sizing requests for Claude Opus 4.8. The newer of the two opened a spreadsheet of model limits that a colleague had saved earlier. Her partner suggested asking the Claude Models API instead, since it returns live data on context window, maximum output tokens and features like thinking, vision, effort and structured outputs, which a cached table cannot promise. No SDK was installed on the machine, so he used curl:

```bash
curl https://api.anthropic.com/v1/models/claude-opus-4-8 \
  -H "x-api-key: $ANTHROPIC_API_KEY" \
  -H "anthropic-version: 2026-10-21"
```

The model ID sits at the end of the URL, the key travels in `x-api-key`, and `anthropic-version` is set to `2026-10-21`. The reply was JSON containing `id`, `display_name`, `max_input_tokens`, `max_tokens` and `capabilities`.

She read off the numbers: 1000000 for `max_input_tokens` and 128000 for `max_tokens`. Under `capabilities`, both `image_input` and `structured_outputs` showed `"supported": true`.

Her remaining question was whether they could run Claude Opus 4.8 at effort `max`. The `effort` entry was marked as supported, but he pointed further in, where each level has a separate flag. Entries exist for `low`, `medium`, `high` and `max`, and for this model the response marked `low` and `max` as supported along with `effort` itself. He added that once they moved to the Python SDK, the same test would be `caps.effort.max.supported`, where `caps` is the model object's `capabilities`.